**Is MCP in Managed Agents an Opus-only thing?** *The sample I saw used `claude-opus-5-6`, and I'd like to try Haiku or Sonnet.*

No. The MCP connector (beta), which links Model Context Protocol servers to Claude Managed Agents, supports models from five families:

- **Haiku:** `claude-haiku-5-5`, `claude-haiku-4-5-20251001`
- **Sonnet:** `claude-sonnet-5-6`, `claude-sonnet-5-5`, `claude-sonnet-5`, `claude-sonnet-4-6`
- **Opus:** `claude-opus-5-6`, `claude-opus-5-5`, `claude-opus-5`, `claude-opus-4-8`, `claude-opus-4-7`, `claude-opus-4-6`, `claude-opus-4-5-20251101`
- **Fable:** `claude-fable-5-2`, `claude-fable-5-1`, `claude-fable-5`
- **Mythos:** `claude-mythos-5-2`, `claude-mythos-5-1`, `claude-mythos-5`, `claude-mythos-preview`

Pass the ID you want as `model` when you create the agent. Two of the IDs include a date suffix, `claude-haiku-4-5-20251001` and `claude-opus-4-5-20251101`, so copy those in full.